Two months after loading its documentation into Zoom Virtual Agent, a software company has retired one feature and shipped another. The technical writer who owns the docs wonders what should happen to the old articles and how often the import ought to run again.

The closing steps of the Virtual Agent Knowledge Base Sync Pipeline, a use case in the partner-built Zoom plugin in anthropics/knowledge-work-plugins, address both questions. Step five is to reconcile stale entries and monitor sync errors. Step six is to re-run the sync on the release cadence. For the writer, that means dealing with entries that no longer match the docs, watching for errors from the sync, and repeating the sync as releases go out. The pipeline is intended for knowledge content that lives outside Zoom and must stay synchronized for Virtual Agent responses.